Ingrid is a platform engineer who looks after sign-in for internal .NET tools that call Claude. She has three requests on her desk. A deployment pipeline should authenticate as a workload, a developer wants to log in interactively, and a tester wants named sets of sign-in settings. All three tools use version 0.6.0 of the same Bedrock library.

A single upgrade addresses the list. Version 0.7.0 of the Anthropic C# SDK's Anthropic.Bedrock package, released on 2026-05-05, added three client features: Workload Identity Federation, interactive OAuth and auth profiles. Workload Identity Federation is the one to look at for the pipeline, interactive OAuth for the developer, and auth profiles for the tester. Version 0.6.0, from 2026-04-23, came before all of them, so Ingrid should move the tools to Anthropic.Bedrock 0.7.0 or later.